Sketching an agent hierarchy for a construction firm, Wen draws a director agent over two manager agents, each with its own crew of workers. She also lists the estimator agent twice, once by plain ID and once at a fixed version.

Neither idea fits a `coordinator` roster, the `agents` list that a lead agent spawns threads from in Claude Managed Agents (beta, `POST /v1/agents`, header `anthropic-beta: managed-agents-2026-04-01`). The depth limit is 1: a referenced agent must not have `multiagent` set itself, which rules out managers that delegate further. Entries must also point to distinct agents once ID strings and `{"type": "self"}` are resolved, so the estimator can appear only once. At most one `self` entry is allowed, and each referenced agent must exist and must not be archived.

Wen flattens the design so that the director lists the workers directly. Anthropic recommends `multiagent_20261001` over `coordinator`.